**Questions and answers on Code w/ Claude 2026 Tokyo**

*Which languages did the event use?*
Most sessions were in English, and some were in Japanese. The agenda flagged the Japanese ones, which included "How to integrate Claude into your daily life" by Yuta Hayashi of Determinant, Inc. and "Code less, query more with sub-agents and data" by Kenta Yamamoto of primeNumber Inc. Live simultaneous interpretation ran in both directions for the whole event.

*How did demos differ from office hours?*
Attendees could drop by a demo between sessions. Office hours required an advance sign-up and were conducted in English. Both were on offer all day.

*What did the session at claude.com/code-with-claude/session/tyo-ext-evals-for-taste cover?*
According to its description, the subject was an evaluation (eval) system constructed from real user projects. The system is described as rubric-driven, that is, scored against set criteria, and as replayable, meaning that its cases can be rerun.

*What did that eval system report, and how quickly?*
The session description says that each model change yielded signals in less than 6 hours. Those signals covered quality, cost, latency, errors and tokens, the units of text that a model processes.

*Did the eval system remain only a testing tool?*
The description says that it grew into something more: it "Evolved into dev flywheel powered by real user dissatisfaction signals." A dev flywheel is a development loop that keeps reinforcing itself, and in this account its driving input was evidence that actual users were dissatisfied.